**We normalize everything to OCSF. Do Security posture events fit?**

*Our pipeline doesn't keep vendor field names, and I'd like to use Anthropic's sample detections anyway.*

They do. Security posture activities from the Compliance API Activity Feed can be stored as Open Cybersecurity Schema Framework (OCSF) events, and Anthropic documents a mapping of their fields for that case, titled "Map Security posture events to OCSF."

The sample detection rules are written with the Activity Feed's own field names, such as `status`, `action`, `actor.type` and `actor.user_id`, in no particular query language. Use the mapping to find where each of those fields sits in your OCSF events when you rewrite a rule for your SIEM.